**MCP connector and Claude 4-series models**

The MCP connector, which lets Claude Managed Agents (beta) use Model Context Protocol (MCP) servers, works with six Claude 4-series model IDs:

- `claude-opus-4-8`
- `claude-opus-4-7`
- `claude-opus-4-6`
- `claude-opus-4-5-20251101`
- `claude-sonnet-4-6`
- `claude-haiku-4-5-20251001`

Four are Opus models, one is a Sonnet model, and one is a Haiku model. Two of the IDs include a date suffix. The connector supports models outside the 4-series as well.